**`mcp-client-2025-04-04`: deprecated, and how to migrate**

`mcp-client-2025-04-04` is the deprecated beta header of Claude's MCP connector, which connects Messages API requests to remote Model Context Protocol (MCP) servers. Migrating means switching the header to `mcp-client-2025-11-20` and relocating tool configuration. The old version kept it in the server definition under `tool_configuration`. The new pattern places it in the `tools` array as an MCPToolset object, an entry with type `mcp_toolset`, and supports allowlisting, denylisting and per-tool configuration. This migrated fragment enables only two tools:

```json
"tools": [
  {
    "type": "mcp_toolset",
    "mcp_server_name": "example-mcp",
    "default_config": { "enabled": false },
    "configs": {
      "tool1": { "enabled": true },
      "tool2": { "enabled": true }
    }
  }
]
```